A backend developer, Sofia, opens a pull request from a long-lived branch and asks what starting point the automated security scan compares her work against.

The ci-review skill of the Claude Security plugin for Claude Code, run by the plugin's GitHub Action, takes it from the probe file `.git/claude-security-probe.json`. When `pull_request.merge_base` there is a sha, that commit is the scan's base. The skill then follows the plugin's scan-changes recipe, its written procedure for scanning changes, treating the work as a branch's changes with `--base <merge_base>`. When the probe file gives no such sha, the recipe's default base order applies.

If Sofia's range turns out to have no changed files, the skill says so in one line and stops. Otherwise it starts no later step until the recipe's redactor has finished.